A browser-automation script that clicks through the Claude Console is how the DevOps contractor for a car-wash membership app intends to connect a Google Cloud KMS key, because his client wants setup captured as code.

Claude Platform offers a better route. Adding and attaching a customer-managed encryption key (CMEK) can be scripted with the Admin API. The manual alternative is the Claude Console: add the key under **Encryption keys** on the Data retention page, click **Verify**, then attach it to a workspace. Attaching a key can't be undone.

His next client reaches Claude through Claude Models on Google Cloud (Anthropic managed). That product uses the Claude Platform steps for adding and attaching the key. There he needs the `roles/claude.admin` IAM role in place of Organization Admin, and he opens the Claude Console from Google Cloud.